**`vN/traces/<id>_rep<k>.json`**

`vN/traces/<id>_rep<k>.json` is the transcript of case `<id>`, repetition `<k>`, from round N of eval hill-climbing on a Claude-powered app. One is written for every case, held-out test cases included, because the report and the before/after pairs need them. Their presence on disk does not compromise the held-out data. Protection happens at hand-off: the Analyze step, which proposes the next change, is passed only the train files.